**Claude Code 2.1.336: Remote Control, `/help` search and Desktop links**

Claude Code 2.1.336 added three interface features. Remote Control can answer a permission prompt raised by an in-process agent teammate. The command lists in `/help` became searchable, and search fields changed to one line instead of a box. In Claude Code Desktop's terminal, file names and labelled links became clickable, a feature listed for macOS and Linux.